**`system.message` support by model family**

`system.message` events append system-level context to a session in Claude Managed Agents (beta), and support depends on the agent's primary model only. The supported models are:

- Opus: Claude Opus 4.8 and later.
- Sonnet: Claude Sonnet 5.5 and later, which leaves out Claude Sonnet 5.
- Haiku: Claude Haiku 5.5.
- Fable: Claude Fable 5, Claude Fable 5.1 and Claude Fable 5.2.
- Mythos: Claude Mythos 5, Claude Mythos 5.1 and Claude Mythos 5.2.